Real-time applications need quick responses, and high-volume processing puts weight on price. For workloads like these, as well as subagent tasks and cost-sensitive deployments that still need strong reasoning, the suggested starting point on Claude Platform is Claude Haiku 5.5. It is the Claude model matched to the need for the lowest latency and the lowest price.